**Remembered approvals for Microsoft 365 write tools over SSH**

A user working in a Code session on an SSH host may want an approval for a write tool of the built-in Microsoft 365 connector to be remembered. Claude Desktop on 3P does this beginning with version 20.24353.0, provided the tool in question presents the option on its prompt. The option to select is **Always allow**, which the app then retains on that host.